Learning which integration types produce the deepest lock-in for a particular product calls for looking across several customers at once. A founder can ask Claude to find those patterns, and also to suggest what could be built or enabled so that customers now at the surface become more deeply integrated. In Anthropic's Founder's Playbook, this request follows the workflow integration audit of a startup's top ten customers, which supplies the group that Claude analyzes.